**First running result: short, with no outside text**

The first running result is the `tool_result` with `status: "running"` that turns a call into an async tool call on the Claude Messages API. Keep it brief. Content that reads like a final outcome can lead Claude, for example `claude-opus-5-6`, to treat the call as finished. The work's output goes in late results, which are later `tool_result` blocks for the same call. Text from sources outside your control stays out of this first block.

```json
{ "type": "tool_result", "tool_use_id": "toolu_03", "status": "running", "content": "The crawl is still running. Job ID: crawl_9." }
```